# Reviewing Claude's Edits in the VS Code Extension (Claude Code 2.1.336)

Claude Code is Anthropic's agentic coding tool, and its VS Code extension lets a developer inspect a plan, grant permissions and review diffs inside the editor. Version 2.1.336 adjusted each of these stages. Some adjustments apply only to the interface that the changelog calls the "new look", as opposed to the "old look".

**The plan.** In the new look, the plan title now brings back the plan tab. Comments are available there while the plan waits for approval.

**Permissions.** A permission prompt asks the user whether Claude may proceed with an action. Two prompts became more explicit about loss. A warning now appears before the removal of a worktree discards work, and the "allow all edits" answer states that it allows deletes as well.

**Proposed diffs.** A diff shows the difference between a file and Claude's change to it. In chat tabs, the Accept and Reject icons and commands work once the user has clicked into the diff. Each change in a proposed diff used to carry a trash icon; 2.1.336 put a chevron in its place. The chevron folds the bar, and the gutter icon unfolds it again. In the chat itself, Ctrl/Cmd+W closes the chat.

**Finished work.** In the new look, Open diff shows a completed edit in the diff editor together with the whole file. The rows for the Grep and Glob tools, which report files that Claude found, list those files as links beneath the row.